# Worked example: adjusting a workspace's rate limits with the Claude API beta

An administrator wants to set a rate-limit override for one workspace and later undo it. The Claude API beta reference provides rate-limit endpoints at two levels, the organization and the workspace.

The administrator starts with the organization's limits. List Organization Rate Limits returns the organization's Messages API rate limits:

```
GET /v1/organizations/rate_limits
```

Next comes the workspace. The first call below lists the workspaces, and the second retrieves a single one by its ID:

```
GET /v1/organizations/workspaces
GET /v1/organizations/workspaces/{workspace_id}
```

With the workspace chosen, List Workspace Rate Limits shows that workspace's rate limits:

```
GET /v1/organizations/workspaces/{workspace_id}/rate_limits
```

The change itself goes through Set Workspace Rate Limits, which acts on one rate-limit group in a workspace:

```
POST /v1/organizations/workspaces/{workspace_id}/rate_limits/{rate_limit_id}
```

That endpoint both sets and clears rate-limit overrides. When the override is no longer wanted, the administrator sends another `POST` to the same path to clear it.

Other workspace tasks use neighboring paths. Had the administrator needed a new workspace, `POST /v1/organizations/workspaces` would have created it. Updating the workspace itself is a `POST` to `/v1/organizations/workspaces/{workspace_id}`, a different call from the rate-limit override. Archiving it takes `POST /v1/organizations/workspaces/{workspace_id}/archive`.